# Design note: Claude Tag as first responder for bug reports

**Problem.** Reports in our engineering channel sit open because each one needs an engineer to drop planned work, reproduce the bug and locate the cause. Most of the cost is in that investigation. The eventual change is usually small.

**Proposal.** Use Claude Tag, which is Claude added to the channel as @Claude, with the repository connected, and give it standing work: an instruction sent once that lets it act on new reports without a tag. This requires Respond automatically to be turned on for the channel. After the single instruction message, Claude tries to reproduce every new bug report.

**Expected output.** Each report gets one of two results. Claude posts either a draft pull request or a description of what it tried.

**Why the team keeps control of merges.** Acting without a tag does not put Claude's changes outside our process. Claude Tag makes them in its own copy of the code, and the pull request comes from its own GitHub account. Our branch protection and review rules cover that pull request, and whether it merges is an engineer's call.

**Changing course later.** The standing instruction can be revised or ended. Claude lists a channel's standing instructions when someone asks, which gives the team a way to see what is active and then change or stop any one of them.